Linked billing on the Claude Platform (beta) divides the work between two parties: the third-party platform sends the requests, and Anthropic bills the end customers directly. Anthropic hosts both the approval flow and the billing, so the platform has no metering or invoicing to build. Anthropic says this lets platforms launch faster.